**`disableAllHooks` follows settings precedence in Claude Code**

The `disableAllHooks` setting, which turns off Claude Code hooks without removing them, can appear in more than one settings file. Claude Code uses the value left after settings precedence applies, the ordering that decides which file wins. A project's `.claude/settings.json` containing this value overrides a `true` in your user settings:

```json
{
  "disableAllHooks": false
}
```

A `true` at the user level therefore doesn't guarantee that hooks are off in every project.